Anthropic SDK OpenTelemetry tracing, which emits a span for each request that the SDK sends, is available for the Messages API with all models on seven platforms. They are the Claude API, Claude Platform on AWS, Claude Models on Google Cloud (Anthropic managed), Amazon Bedrock, Amazon Bedrock (bedrock-runtime), Claude Models on Google Cloud (Google managed), and Microsoft Foundry. The feature's status is stable on each of them.